The monthly AI bill at a small software company keeps growing, and the finance lead asks the CTO whether they could spend less without shipping worse results. The CTO wants a method and a precedent.

Bubble's Claude customer case study offers both. After switching from its previous provider to Claude, the no-code app platform built an internal evaluation suite, a set of tests that benchmarks each model upgrade against quality, latency and cost. When Bubble moved to Claude Sonnet 4.6, it found that the model matched the output quality of larger models at lower cost and with faster response times. Bubble reduced inference costs, the costs of running the model, while maintaining app generation quality. AI Engineering Lead Zachary Tessler said: "The resulting apps still have all the sophistication and visual quality we were previously seeing, but with much faster responses."